**My Zoom Contact Center UI won't open at all. Where do I look?**

Look at the credentials and the startup sequence. The fast decision tree in the Contact Center Web preflight runbook, part of the partner-built Zoom plugin in Anthropic's knowledge-work-plugins repository, maps a UI that does not open to an invalid `entryId` or `apiKey`, or to a missing init/listener sequence. The runbook ties `entryId` to chat, video and ZVA entry points and `apiKey` to scheduled callback and campaign/tag use cases, so confirm the credential your case uses. Then check that the SDK context is initialized early and that listeners are registered before actions.